**Oscillating motion in the slack-gif-creator skill**

The slack-gif-creator skill, kept in Anthropic's anthropics/skills GitHub repository, is a folder of instructions and utilities that Claude loads to make animated GIFs for Slack. It describes eight animation concepts: shake/vibrate, pulse/heartbeat, bounce, spin/rotate, fade in/out, slide, zoom, and explode/particle burst. Three of them can draw on a sine wave, and they differ in which property of the object the wave controls.

In a shake or vibrate effect, the wave controls position. The object's x coordinate, y coordinate, or both are offset by `math.sin()` or `math.cos()` of the frame index. Small random variations are added on top so that the movement feels natural.

In a pulse, the wave controls size. The object is scaled between 0.8 and 1.2 of its base size, and the rhythm comes from this expression, where `t` is the animation's progress:

```python
math.sin(t * frequency * 2 * math.pi)
```

A heartbeat is a variant of the pulse. The sine wave is adjusted so that two quick pulses are followed by a pause.

In a wobble, the wave controls angle. An ordinary spin rotates the object around its center with PIL, the Python imaging library that the skill draws with, and changes the angle linearly:

```python
image.rotate(angle, resample=Image.BICUBIC)
```

Driving `angle` with a sine wave instead of a linear change turns the spin into a wobble.

The skill encourages combining concepts within one GIF, and it names bouncing with rotating and pulsing with sliding as examples.